OpenTelemetry export for the Claude API's `/v1/messages` endpoint is eligible for zero data retention (Legacy ZDR and the beta Enterprise Frontier Safeguards ZDR), and spans have the same ZDR eligibility as the feature that produces them. It is not HIPAA eligible, although HIPAA organizations can export metadata. SDK spans go directly from your environment to your exporter. After delivery, the service you chose holds the data, outside Anthropic, under that service's retention and access controls.